Claude Code's auto mode classifier, the separate model that reviews most actions before they run, allows pushes to any branch of the repository being worked in. That includes the default branch. One exception applies: any other branch whose name marks it as a deploy target, such as `production` or `gh-pages`. The classifier judges a push to such a branch on its own terms.